Parallel is a plugin listed in the Claude marketplace at claude.com/marketplace/plugins/parallel. Its listing describes it as "Web search, web research, and web scraping for public pages." A person who adds it to Claude can search the web and read pages without an account. The scraping it offers is described as covering public pages.